**Do file checks need their own endpoint and secret?**

*We already run prompt checks through Inference hooks on Claude Enterprise. I was about to provision a second URL and signing key for uploads. Needed?*

No. File checks (beta), which let your AI security server allow or deny files uploaded on claude.ai, use the same endpoint and the same signing secret as prompt checks. They also share the **Failure handling** setting, which decides what happens to an upload when your server doesn't answer. Three other controls apply to file checks as well: shadow mode, the rollout percentage and **Limit by role**. Review those existing settings before turning on **Check files**, because they will shape how uploads are treated.